**Bearer tokens from our provider already work against our self-hosted Claude Managed Agents server. Doesn't that mean terminal login is enabled too?**

Not yet. Terminal login needs a native application registered in your identity provider, and the server has to be told about it. In the settings file, find your provider's issuer entry under `auth.issuers` and add two fields, `login_client_id` and `login_scopes`:

```yaml
auth:
  issuers:
    - name: okta
      issuer_url: https://login.example.com/oauth2/default
      audiences: [api://cma-server]
      login_client_id: 0oa1b2c3d4e5f6g7h8i9
      login_scopes: [openid, cma-server.access]
      roles:
        - group: cma-admins
          role: admin
```

The values shown are examples, so substitute the ones for your own application and provider. After editing the file, restart your servers. Developers can then run `cma-server-admin login` and use the `ant` CLI as themselves.